Chat and Cowork unified belongs in any Enterprise total of spend, tokens, or messages for Chat and Cowork. It's the line that reports usage from members who have the new unified Claude experience, so leaving it out makes the Chat and Cowork numbers seem to drop as members move over. Counting people works differently: use the overall active users count instead of adding products together, because one person can be active in more than one product.